The Terraform lock file deserves a place in version control for any project built on the Anthropic Terraform provider, which manages Claude Platform resources as code. The provider is in beta, and during the beta its resource types and the arguments that they accept can change. With the lock file committed, you decide the moment at which your configuration adopts those changes.